A Claude Enterprise member who can't start fixes in Claude Security, can't use Claude Code remote control, and can't run Claude Code in the cloud may be missing a single custom role capability. All three become unavailable when Claude Code cloud sessions is off. That capability is the one that grants or restricts running Claude Code sessions in the cloud.